**Missing narration during a Claude Sonnet 5.5 agent run**

A user watches an agent call tool after tool and sees only a few brief remarks. Claude Sonnet 5.5 may be reporting its findings and next steps all along, because only its shortest notes are delivered as ordinary `text`. Once a note runs past a sentence or two, the Claude API returns it as a progress-update `thinking` block, whose text is empty under the default `thinking.display`. The gap matters most wherever people follow the work live, as in a chat product, and an interface that renders nothing but `text` can look quiet there.